While reading through the TRES schema, a systems analyst hunts for the account to record when a customer's invoice is matched to an incoming crypto payment. She finds a query whose name mentions payments and accounts, and it seems to fit. The tres-invoice-bill-matching skill in the TRES Finance plugin for Claude Code warns against using it here.

That query, `paymentToInternalAccounts`, maps wallet to asset on the TRES side and is useful for payout workflows. It is not the source of `depositAccountId` for `matchApAr`, the mutation that links a sub-transaction to an invoice or bill. That argument needs an ERP integration account, meaning a general ledger account in Xero, QuickBooks Online or NetSuite. The skill takes it from the `depositAccount.id` already set on the invoice or bill, or otherwise from the user's pick among the ASSET-type results of the `integrationAccount` query.